A backend developer at a game studio wrote a parser that expects a bare JSON array of requests for higher spending caps. It fails on the first response, and after a quick patch it fails again on an unexpected null.

Both failures come from the response shape of the Claude API's List Spend Limit Increase Requests endpoint, `GET /v1/organizations/spend_limit_increase_requests`. The endpoint returns an object with two fields. The first, `data`, is an array of `SpendLimitIncreaseRequest` objects, one for each request listed. The second, `next_page`, is either a string or null; as a string it is the cursor to send in the `page` query parameter of a later call.

```json
{
  "data": [],
  "next_page": null
}
```

The fix is to iterate over `data` rather than the top level, and to declare `next_page` as a nullable string.